`Agent: savedID` looks reasonable to a developer wiring up a repair-estimate feature for a chain of bicycle shops, yet the Go struct for starting a run expects something other than a bare string in that field.

In the Anthropic Go SDK, a Claude Managed Agents session names its agent through a union type, `anthropic.BetaSessionNewParamsAgentUnion`, a struct with one field per accepted form. The form for a plain ID is `OfString`, wrapped with `anthropic.String`:

```go
agentRef := anthropic.BetaSessionNewParamsAgentUnion{
    OfString: anthropic.String(agent.ID),
}
```

That value goes in the `Agent` field of `anthropic.BetaSessionNewParams`, which is passed to `client.Beta.Sessions.New`. Here `agent.ID` is the ID returned earlier by `client.Beta.Agents.New`; the shop's stored copy of it goes in the same place. When a specific agent version is needed, the typed `OfBetaManagedAgentsAgent` variant is used instead, named `OfBetaManagedAgentsAgents` in Go SDK 2.16.0 and earlier.